**The one kind of memory error an agent receives**

In Claude Managed Agents (beta) self-hosted sandboxes, just one category of memory error reaches the agent: a tool error from `write` or `edit` declining to modify a protected store's directory. For such a store, no local file is uploaded, and a write attempted against the memory-store endpoints using the per-session `secret` is turned away as well. A store gets this treatment when it is attached with `access: "read_only"`.